An admin who worries about erasing a colleague's work while responding to a lost device has an option on Claude Team and Enterprise plans that deletes neither chats nor projects. The colleague also stays a member of the organization and keeps their role, and they can sign in again right afterward. The option that behaves this way is "Sign out everywhere," currently in beta.